Claude Startups, Anthropic's program for founders building on Claude, includes community benefits. Members get access to events like Founder House, hackathons and meetups, although space is limited. They also get access to Anthropic's Startup Newsletter, which carries product and ecosystem news and offers a chance to be featured. Anthropic listed these benefits in its October 6, 2026 announcement.